**Where to find the 429 class in each SDK**

Knowing a Claude API exception's short name is not enough; code must also say where the class lives. Take the rate-limit class. Python writes `anthropic.RateLimitError` and TypeScript writes `Anthropic.RateLimitError`. Java finds `RateLimitException` under `com.anthropic.errors.*`. PHP and Ruby keep errors in their own namespace, so PHP uses `Anthropic\Core\Exceptions\RateLimitException` and Ruby goes through `Anthropic::Errors::*`. The bare form `Anthropic::RateLimitError` is wrong for the Anthropic Ruby SDK.